**Before I add Google Drive to Claude from the marketplace, I want to know exactly which operations it exposes. What's the tool list?**

The Google Drive listing in the Claude marketplace provides eleven tools:

- `copy_file`
- `create_file`
- `download_file_content`
- `get_file_metadata`
- `get_file_permissions`
- `list_recent_files`
- `read_file_content`
- `search_files`
- `share_file`
- `trash_file`
- `update_file`

Judging by the names, the set goes beyond searching and reading. It also covers creating, copying, updating, sharing and trashing files, along with retrieving a file's metadata and permissions and listing recent files. The listing itself is at claude.com/marketplace/plugins/google-drive, under the tagline "Search, read, and upload files instantly."